$100 million is the amount Anthropic said it has committed to three kinds of help for partners: training, dedicated technical support and shared marketing. Anthropic stated the figure alongside its aims of letting any partner develop a practice around Claude and helping customers locate qualified partners. Those aims are the reasons Anthropic gives for creating the Claude Partner Network.